Cost can be grouped by workspace or by labeled project, and the organization type settles which applies. Labels on claude.ai projects, known as project tags (beta), are intended for Claude Enterprise organizations. A team that runs a Claude Console organization and wants its cost divided up should split it by workspace, which is done with the Usage and Cost Analytics API.